# Questions and answers: who downloaded my console settings into Claude Code?

**How does an admin see which developers received the Enterprise Admin Console settings?**
Turn on the switch named **Report desktop usage to this organization**. It's in **Organization settings**, under **Desktop 3P**, on the **Telemetry & updates** page. The console shows Claude Code settings downloads while the switch is on.

**Does the switch do anything else?**
Yes. It also causes users' Claude Desktop apps to report session, token, and estimated-cost counts to Anthropic.

**Where is the overall count?**
The console's Claude Code page shows how many members have downloaded the settings since the last saved change. A change to any group's policy counts as a saved change.

**Where is the per-person detail?**
On the Desktop usage page, the Team table lists the Claude Code version and the time of each member's last download within the period that you pick on the page.

**What does the Hooks ignored badge mean?**
It marks a download made by a Claude Code version earlier than 2.1.336. The badge appears while your saved JSON, or the JSON of any group, contains hooks.

**A member's last download came from a newer version. Why is a badge still shown?**
The Team table shows a member's latest badged download in two cases: when it's the member's last download, and when it happened within the 24 hours before the last download. A member who downloaded with an old version in the morning and a newer version that afternoon falls under the second case.

**Does a download prove that hooks are running?**
No. It shows only that Claude Code received the settings, so check the hooks on each computer separately.